**Minimum request changes to switch on auto-summarization**

*Python SDK, Messages API, Claude Opus 5.6. What exactly do I add so long conversations get compacted?*

Two things, because threshold compaction (beta) is opt-in on the Messages API. Put an edit of type `compact_20260112` in `context_management.edits`, and send the `compact-2026-01-12` beta header, which the Python SDK takes through `betas`:

```python
client = anthropic.Anthropic()
response = client.beta.messages.create(
    betas=["compact-2026-01-12"],
    model="claude-opus-5-6",
    max_tokens=16000,
    messages=[{"role": "user", "content": "Help me plan a data migration"}],
    context_management={"edits": [{"type": "compact_20260112"}]},
)
```

Note the spelling: the edit type uses underscores and the header uses hyphens. Once enabled, the API summarizes older context when input tokens reach the trigger, 150,000 by default. `max_tokens` also caps the summary, so leave room for a long one.